`[REQUIRED]`/`[TUNE]` tagging lets the owner of a Claude-powered app accept a `/claude-api hillclimb` diff selectively. Every change applied to the codebase at the end of the eval-driven loop carries one of the two tags. `[REQUIRED]` marks a fix for something broken, for instance a parameter that errors on the target model. `[TUNE]` marks a judgment call that improved the eval score but that the owner could reasonably decline.